Inside the eval runner for a Claude-powered subtitle translator sits a hard-coded rate table and a line that copies the model name from a settings file into every result. The hill-climbing workflow in the Claude API skill (`/claude-api hillclimb`), which reruns a fixed eval after each change, calls for removing both. A row in `results.jsonl` (one per case per repeated run) records `model` from the API response, not from config:

```json
{ "model": "claude-opus-5-6",
  "usage": {"input_tokens": 1200, "output_tokens": 480} }
```

The reason is cost. `cost_usd` is derived from each row's `model` × `usage`, plus `judge_model` × `judge_usage` when those keys are present for a grading model. Since the rate follows the model named in the row, swapping models between rounds can't carry a stale rate forward, and the runner doesn't compute cost at all.